**Q: Single-page app, Zoom OAuth, `state` already in place. Anything to add?**

Add PKCE. Among its OAuth best practices, the Zoom plugin in Anthropic's knowledge-work-plugins repository recommends combining the `state` parameter with PKCE for mobile apps and single-page apps (SPAs). Your `state` value handles Cross-Site Request Forgery (CSRF), and PKCE covers a different problem, authorization code interception. In the plugin's combined example, PKCE means generating a `code_verifier` and `code_challenge`, adding two parameters to the authorization URL, and passing the verifier when the code is exchanged for tokens:

```javascript
authURL.searchParams.set('code_challenge', code_challenge); // PKCE
authURL.searchParams.set('code_challenge_method', 'S256');
```